**How does the mount path relate to `ANTHROPIC_IDENTITY_TOKEN_FILE` on EKS?**

*I pointed the variable at the mount directory. Should it be the file?*

Point it at the file. For Workload Identity Federation with the Claude API, the `serviceAccountToken` source of a `projected` volume uses `path: token`, and the volume is mounted read-only at `/var/run/secrets/anthropic.com`, so the variable's value is `/var/run/secrets/anthropic.com/token`. The relevant parts of the Pod spec:

```yaml
spec:
  serviceAccountName: inference-worker
  volumes:
    - name: anthropic-token
      projected:
        sources:
          - serviceAccountToken:
              audience: https://api.anthropic.com
              expirationSeconds: 600
              path: token
  containers:
    - name: app
      image: your-registry/inference-worker:latest
      env:
        - name: ANTHROPIC_IDENTITY_TOKEN_FILE
          value: /var/run/secrets/anthropic.com/token
      volumeMounts:
        - name: anthropic-token
          mountPath: /var/run/secrets/anthropic.com
          readOnly: true
```

The container also needs the federation ID variables, omitted here.